**Q: I'm wiring up web fetch in the Claude API beta and would like some say over where the fetchable URLs come from. Is there a setting for that, and how fine-grained does it get?**

The object for this in the beta Messages reference is `BetaWebFetchURLSources`, which sets which sources contribute to the set of URLs that web fetch may fetch. Each of its keys is a tagged variant.

The `user_input` key is a simple switch between `all` and `none`. The two tool filters offer four choices each: `all`, `none`, `only` or `except`. With `only`, just the results of the tools you name count. With `except`, every result counts apart from those of the named tools. Any tool named in a filter must be declared in the same request's `tools[]`.